# How to review Zoom token-handling code

The OAuth token lifecycle guide in the partner-built Zoom plugin (in Anthropic's knowledge-work-plugins GitHub repository) names five best practices for Zoom tokens: cache S2S tokens, refresh before expiration, always save the new refresh token, encrypt tokens at rest, and handle revocation gracefully. Each one can serve as a review check. An access token authenticates API calls and lasts 1 hour, and a refresh token obtains a new access token without user re-authorization.

**1. Look for a cache.** S2S OAuth tokens belong in Redis with a TTL (time to live) 10 seconds shorter than their lifetime. Requesting a new token on every API call is the pattern to reject.

```javascript
await redis.setex('zoom_token', expires_in - 10, access_token);
```

**2. Check when the refresh fires.** It should run with 5 minutes (300000 milliseconds) still remaining. The guide calls a refresh triggered by a 401 error too late.

```javascript
if (expiresIn < 300000) {
  await refreshToken();
}
```

**3. Confirm that both tokens are stored.** Saving only the access token after a refresh is marked as wrong.

```javascript
const { access_token, refresh_token } = await refresh();
await saveTokens({ access_token, refresh_token });
```

**4. Find the encryption step.** Tokens are encrypted before the database write and never stored as plain text.

```javascript
const encrypted = encrypt(access_token, CIPHER_KEY);
await db.query('UPDATE users SET token = ? WHERE id = ?', [encrypted, userId]);
```

**5. Test the revocation path.** On error 4741, the app deletes that user's stored tokens and redirects the user to authorize again.

```javascript
if (error.code === 4741) {
  await deleteUserTokens(userId);
  res.redirect('/auth'); // Re-authorize
}
```